**Managed Agents platforms and their security differences**

Claude Managed Agents, whose beta header is `managed-agents-2026-04-01`, is in beta on the Claude API, Amazon Bedrock, Claude Platform on AWS, and Claude Models on Google Cloud (Anthropic managed). Two of the four carry security caveats. Amazon Bedrock does not offer some settings and uses other defaults for some. On Claude Models on Google Cloud (Anthropic managed), learn how access works through Google Cloud IAM before relying on workspaces to limit access.